A translation agency's observability vendor has asked it to send data to a different hostname. The admin in charge of Claude API trace export plans to swap the hostname in the Console and leave everything else as it is, since the API key hasn't changed.

That edit needs more than one field. A telemetry destination stores the endpoint for OpenTelemetry spans together with request headers, such as the `authorization` value. Changing the host in the **OTLP endpoint URL** requires entering the header values again, so the admin should have the vendor's key at hand before starting.

The destination may also have a **Traces endpoint URL**. If so, that URL has to be given the same new host, or be cleared. The edit is made by clicking the destination on the OpenTelemetry settings page while the **Workspace** filter shows **All**, then clicking **Save**.